**Q: In a plan-validate-execute Agent Skill, isn't having the agent write out a plan file enough? The validation script feels like extra work.**

The validation script is the key ingredient. Plan-validate-execute, the pattern for batch or destructive operations, depends on checking the agent's plan against a source of truth before anything is executed. Take a PDF form filling skill, where `field_values.json` is the plan (each field name mapped to its intended value) and `form_fields.json` is the source of truth extracted from the form. The check is this command:

```bash
python scripts/validate_fields.py form_fields.json field_values.json
```

It confirms three things: every field name in the plan exists in the form, the types are compatible, and no required fields are missing. If it fails, the agent revises `field_values.json` and validates again.